Priya is renaming a module across a large Python codebase with Claude Code, and she spends the afternoon approving one permission prompt after another. She wants the work to flow without her, but she doesn't want to remove every check.

Auto mode in Claude Code fits this need. It lets Claude Code run without routine permission prompts by routing tool calls through a classifier, an automated reviewer that blocks what it judges irreversible, destructive, or aimed outside her environment. She can switch to auto mode mid-session, back out of it, or start a session in it, because auto mode is one of Claude Code's permission modes. By default the classifier trusts only the working directory and the current repo's configured remotes, so actions aimed at other destinations, such as a team cloud bucket, are blocked until she lists them in `autoMode.environment`.